**Q: If the same ad runs in two states, I figure I have to pay for two Claude calls to moderate it. True for the Cookbook approach?**

Not in the Claude Cookbook guide "Content policy enforcement with Claude". Changing the placement context doesn't re-invoke the model, so fields extracted once can be re-evaluated with zero model calls:

```python
evaluate(active["rules"], fields,
         {"country": "US", "state": "CA", "channel": "display", "advertiser_tier": "managed"}).explain()
```

In the guide's example, one gambling ad's fields gave BLOCK with `"state": "NJ"`. Rule `5.1_nj_gambling_helpline` fired because the disclaimer, "Gamble Responsibly.", didn't match `1-800-GAMBLER`. The same fields gave APPROVE with `"state": "CA"`, where that rule is out of scope. The ad and policy are synthetic and don't represent real advertising requirements.